At a regional credit union, IT administrator Helga wants a script to talk to Zoom every morning before staff arrive. No one will be there to click an approval screen, so she needs a way for the script to get access by itself.

Server-to-Server OAuth is the method for server-side automation without user interaction, according to the authentication reference in the Zoom plugin for Claude (partner-built, in Anthropic's knowledge-work-plugins repository). The script requests an access token with a single POST:

```bash
curl -X POST "https://zoom.us/oauth/token?grant_type=account_credentials&account_id={accountId}" \
  -H "Authorization: Basic {base64(clientId:clientSecret)}"
```

The grant type, `account_credentials`, and the `account_id` go in the URL's query string. The header carries the client ID and client secret, joined by a colon and base64-encoded, after the word `Basic`. Helga fills in `{accountId}` and those two credentials; the request involves no redirect and no auth code.